**Status labels for a help-desk widget**

A support widget that Aisha is building needs four labels: connected, failed, cancelled and finished. So far she guesses the state with timers, and a cancelled reply looks the same as a broken one.

The `MessageStream` returned by `anthropic.messages.stream()` in the Anthropic TypeScript SDK emits an event for each state. `connect` is the first event and fires when the connection with the Anthropic API is established. `error` fires with an `AnthropicError` when an error is encountered while streaming. `abort` fires with an `APIUserAbortError` when the stream receives a signal to abort. `end` is the last event fired in the stream.

```ts
import Anthropic from '@anthropic-ai/sdk';

const anthropic = new Anthropic();

const stream = anthropic.messages.stream({
  model: 'claude-sonnet-5-6',
  max_tokens: 1024,
  messages: [{ role: 'user', content: 'How do I reset my router?' }],
});

stream.on('connect', () => console.log('connected'));
stream.on('error', (error) => console.log('failed', error));
stream.on('abort', (error) => console.log('cancelled', error));
stream.on('end', () => console.log('finished'));
```